A tabletop publisher generates lengthy campaign books with Claude. Long chapters get cut off and picked up again, and declined requests go to a second model. The developer assumes that the second model will carry on mid-sentence and that every pickup has the same safety net.

Both assumptions are wrong when server-side fallback (beta, Messages API), which retries a refused request on another model, is combined with Resumable Messages. First, with Resumable Messages turned on, the fallback model starts the interrupted text again. It doesn't continue from where the first model stopped, so the editor should expect that passage to restart.

Second, no fallback runs on a request that resumes after `max_tokens` or after the server timeout. Setting `fallbacks` doesn't bring a retry there, so the code that resumes a chapter needs its own handling for a `stop_reason` of `refusal`.